**Which documents cold-start-interview reads**

The cold-start-interview skill in Anthropic's product-legal plugin, from the claude-for-legal repository, learns a company's risk calibration, meaning what blocks a launch and what ships there. It directs Claude to past launch review docs and warns against reading PRDs in their place. The skill gives its reason directly: "The PRD tells you what the feature does. The review doc tells you what the lawyer worried about. You want the second one."